**Q: What is the "context document" in Claude Academy's AI Fluency for K-12 Educators course? Is it a one-time assignment?**

It is a short, reusable document that gives AI context about you as an educator, and you keep using it after the exercise ends. You build it in the lesson on the 4D Framework (Delegation, Description, Discernment, Diligence), then reuse it throughout the course and expand it as you learn how you want to use AI in your practice.

The document starts with your values and continues with your role, students and goals. Building it takes four steps: write down your values, have an AI interview you, ask the AI to synthesize the document, and tag it to the 4Ds. Leave student-identifying details out of the AI conversation.